**My first Managed Agents session works. But isn't this fire-and-forget: define an agent, kick it off by hand, wait?**

Claude Managed Agents (beta) goes further on each of those three points:

- **Definition:** An agent configuration, which covers the model, system prompt, tools, MCP servers and skills, is reusable and versioned. In the Python SDK, the object returned by `client.beta.agents.create` exposes `agent.id` and `agent.version`.
- **Control during a run:** The session event stream lets your application handle events and steer the agent while it is still running.
- **Starting runs:** Scheduled deployments run your agent on a recurring cron schedule.